**I came back from a long leave to a service that calls `claude-opus-4-8` in fast mode. Did I miss anything?**

You missed a deprecation. On October 30, 2026, Anthropic deprecated fast mode for Claude Opus 4.8 and set its removal for November 30, 2026. The notice said that after removal, requests combining these two values would return an error:

```
model: "claude-opus-4-8"
speed: "fast"
```

The stated way to continue using fast mode was to migrate to Claude Opus 5.5. The deprecation concerned fast mode on Claude Opus 4.8, so the calls to find are the ones that send `speed: "fast"` to that model. Move those to Claude Opus 5.5 if faster output still matters to the service.